"Tool search with embeddings" is a Claude Cookbook recipe written by Henry Keetay and dated November 2025. It shows how to scale Claude applications to thousands of tools. The method is dynamic tool discovery based on semantic embeddings, which are numeric representations of meaning. The recipe appears at platform.claude.com/cookbook under two tags, Tools and RAG & Retrieval.